**History that changes as a side effect**

Consider an application that adds a reminder to the current turn and removes it before the next request. Consider another that converts Claude API messages into its own message types and back, losing detail along the way. Each ends up resending a history unlike the one that the model saw. On Claude Fable 5.1, Claude Haiku 5.5 and the other preserved-thinking models, later `thinking` blocks were recorded against the original history, so they no longer match. These cases are indirect edits, and they break preserved thinking just as deliberate rewrites do.